Site owners who want to decide whether Anthropic-hosted agentic browsers may visit need a way to spot them first. Two signals are available for these browsers, which some Claude products drive at a user's direction. The originating IP address can be compared with the list at https://claude.com/.well-known/sail, and the User-Agent header can be searched for a token. Because a header alone is not proof, both checks matter. The token to look for, and the name the addresses are listed under, is Claude-Agent.